Rewriting someone's job post or offer letter without saying so gives the impression that the tool knows better than the person who wrote it. People who have fixed on a layout also tend to have had a reason for choosing it. These two points are the explanation that job-post-builder, a skill in Anthropic's Small Business plugin, offers for preserving the format of a hiring document the user already has.